**"Fast mode paused: your cloud provider refused a fast request · trying again in 30m." Do I really have to wait half an hour?**

No. Running `/fast on` in your Claude Code session tries again sooner than the 30 minutes the message names.

The message means a fast mode request came back with a 403 or 404 error, so Claude Code dropped the session to standard speed. Fast mode is the option that makes supported models respond faster at a higher cost per token. You can see `Fast mode paused: your cloud provider refused a fast request · trying again in 30m` in the terminal on either Google Cloud provider, Agent Platform or Claude Models on Google Cloud (Anthropic managed). On Agent Platform, this requires Claude Code v2.1.323 or later.